**Q: More reps, or call it done? My hill-climb gains on a Claude-powered app are now about the size of the wobble I get from rerunning unchanged code.**

A: Either is reasonable, and there is a third option. What you describe is the variance bucket in `/claude-api hillclimb` failure categorization: pass/fail flips between identical-code runs are as large as the round-over-round delta. You have reached the noise floor on this lever, so a further edit of similar size can't be told apart from chance. Report the best variant so far. From there, you can stop with that variant, raise the number of reps (repeated runs of the eval cases) to tighten the measurement, or point the loop at a different target.